**When a marketplace entry's source fits no type**

Every plugin entry in a Claude Code marketplace file (`.claude-plugin/marketplace.json`) says where its plugin comes from, and that description has to fit one of the recognized plugin source types. If it fits none, the validator has no shape to accept it under. Running `claude plugin validate <path>` on such a marketplace produces an error, not a warning, attached to the offending entry:

```
plugins.i.source: Invalid input
```

Reading `Invalid input` on a `source` therefore tells a maintainer that no source type matched the object.